**Seeing Claude Code token usage by user and model**

An organization that wants to know who used how many tokens on which model can get that data in its own observability tools as OpenTelemetry Protocol (OTLP) metrics. Token counts, model, and user identity reach every configured destination without extra opt-in, whereas logs and traces arrive only at destinations where they have been turned on. For Claude Code sessions, this relay is a feature of the self-hosted Claude apps gateway.